`tenant`, `agent_id` and `profile_id` are claims in the Claude Tag identity token used for Federated agent access, carried alongside `iss`, `sub`, `aud`, `iat`, `nbf`, `exp` and `jti`. `tenant` is the Claude organization ID and equals the `org/` segment of the subject; it is not the tenant ID of a cloud or identity provider. `agent_id` equals the subject's `agent/` segment. `profile_id` is informational and gives the ID of the bundle the connection belongs to, which begins with `capp_`.